**Sanitizing event data on its way to a model**

Data that reaches an agent from an outside system should not go to the language model untreated. An MCP client already has a pattern for this, because the Model Context Protocol specification defines a security model for tool results. The same model applies when the data arrives as a subscribed event: sanitizing or sandboxing SHOULD happen on the client before the LLM sees the payload. This recommendation belongs to the MCP Events extension, proposed as SEP-3415 and created on 2026-10-05.